Gustavo, who administers a shared build machine, was drafting a cron job to delete old copies of a repository left behind by Claude Code helpers and background jobs.

Claude Code already does this cleanup. It runs a periodic sweep that removes git worktrees (separate working directories with their own branches) that Claude created for subagents and background sessions, once they are older than the `cleanupPeriodDays` setting. Adjusting that setting changes how long they linger.

The sweep can also reach a worktree a developer started by hand. If someone launches `claude --worktree feature-auth` and then backgrounds the session, that worktree becomes a background-session worktree, which the sweep can remove. The sweep keeps worktrees in some cases, such as when they hold changed or untracked files or unpushed commits. Gitignored files don't count as work, so developers should copy out any they need.